**A tool that asked a question nobody answered**

Oluwaseun runs Claude Code from an automated script, connected to a ticketing server over MCP (the Model Context Protocol). Sometimes the server pauses a tool call to ask for input, no answer arrives, and the call runs out of time.

Such a request from the server is called an elicitation. Claude Code 2.1.310 (October 23, 2026) changed the error for exactly this case: an MCP tool call that times out in a non-interactive session while the MCP server's elicitation is unanswered. The error now tells Claude two things, that no answer came and that it should not repeat the call. The change concerned the error's content, and the call still times out. Oluwaseun checks `claude --version` on his automation host to see whether it has 2.1.310.